**Keeping the Claude apps gateway ready during a Postgres failover**

A brief Postgres outage, such as the gap during a database failover, does not have to take the Claude apps gateway out of its ready state. As of Claude Code 2.1.282 (September 24, 2026), operators could have `/readyz` remain ready through a short interruption of that kind. The gateway option introduced for this purpose is `store.readiness_grace_seconds`.